Trail of Bits appears in Powered by Claude, Anthropic's curated directory of businesses that use Claude. According to its listing, the company uses Claude to enhance program analysis for security and vulnerability research in source code. The directory files Trail of Bits under three categories: Cybersecurity, Data and analytics, and Coding tools.